**One of my tools just won't work inside Claude Code's Bash sandbox. Can I exempt only that program?**

Yes. Add a pattern for its command to `sandbox.excludedCommands` in `~/.claude/settings.json`:

```json
{
  "sandbox": {
    "excludedCommands": ["docker compose *"]
  }
}
```

Know what you are giving up. An excluded command has no sandbox limits at all, so the restrictions on writable folders and reachable hosts are gone for it. What governs it is your permission rules and permission mode, which means it can run without an approval prompt. Before exempting the program, try allowing the folders and hosts it needs, since that leaves the command sandboxed. If you do exclude it, write the narrowest pattern the program allows.